# Decision guide: retry `claude import` or configure Claude Code by hand?

When Claude Code says `claude import` "is not yet available in this build", the feature flag that enables the import command is cached as off. Whether a retry can help depends on whether Claude Code fetches feature flags in your setup. Work through these questions in order.

**1. How do you reach Claude?** Through Amazon Bedrock, Google Cloud's Agent Platform, Microsoft Foundry, Claude Platform on AWS, or a Claude apps gateway, Claude Code fetches no feature flags. The command stays unavailable, so configure by hand.

**2. Have you set any of these?** `DISABLE_TELEMETRY`, `DO_NOT_TRACK`, `CLAUDE_CODE_DISABLE_FEATURE_FLAGS`, `DISABLE_GROWTHBOOK`, and `CLAUDE_CODE_DISABLE_NONESSENTIAL_TRAFFIC` each switch off flag fetching. While fetching stays off, configure by hand.

**3. Is this a new installation with no session started yet?** Then the flag hasn't been fetched, and the first attempt can fail even though the feature is available to you. Retry:

```bash
claude          # wait for the session to load, then exit
claude import
```

## Configuring by hand

| What you want to carry over | What to do |
| :- | :- |
| MCP servers | Add them with `claude mcp add` |
| `CLAUDE.md` files | Create them yourself |
| Skills and commands | Create them yourself |
| Subagents | Create them yourself |

The error message also points to `~/.claude/settings.json`. Out of everything `claude import` carries, only the permission mode lives in that file. Claude Code doesn't read MCP servers from it.